Compaction pays off only when a Claude API session is long enough to need it. The feature is a server-side edit that summarizes the conversation and then continues from the summary. Two runs measured for Anthropic's platform docs show the dependence on length: the long run's bill fell by roughly a third, while the short run saved nothing. Such figures are directional, and a project's own measurements decide what holds for its workload.